**We don't have Limble or any other maintenance system connected. I figure that knocks out the maintenance check in the Claude for Manufacturing inspection-to-capa chain?**

That's mistaken. The `inspection-to-capa` skill in Anthropic's Claude for Manufacturing plugin treats the lack of a live CMMS (maintenance system) connector, Limble or any other, as minor. Maintenance history arrives in the same scheduled export as everything else, and the maintenance-correlation check runs on it unchanged. What changes is freshness. The skill tells Claude to name maintenance explicitly as an export-sourced input in the evidence appendix instead of letting it read as live. The reason is that a repair logged after the last export will not be on the timeline at all.